Look at whether the card is visible when the Claude Console blocks you from choosing Enterprise Frontier Safeguards, the beta feature on Claude Platform on AWS. No card at all means you should get in touch with your Anthropic account team. A visible card with a badge points you to the badge's tooltip for the cause and the next action. That badge reads **Ineligible**, and existing workspaces on **Legacy ZDR** (a Legacy Zero Data Retention arrangement) show it.